"Whatever exists, use it; build only what's missing" is the rule `/claude-api build-eval` applies to eval pieces a Claude app already has. It covers test cases (an informal spreadsheet counts), a grader or scoring function, and a harness or script that runs the app over inputs. A grader is wrapped without being rewritten, and a harness receives a thin adapter without being replaced. Which pieces are reused and which are added is stated before any code is written.